**Q: I'm new to Claude Managed Agents and found a folder called `iterate` in the claude-cookbooks repo. What is it for?**

That folder, `managed_agents/example_data/iterate` in Anthropic's claude-cookbooks repository on GitHub, holds a small test fixture. Claude Managed Agents is Anthropic's hosted runtime for stateful, tool-using agents, and this fixture gives such an agent some broken code to repair.

It consists of a `calc.py` with three planted bugs and a `test_calc.py` with three assertions that catch them. The script `CMA_iterate_fix_failing_tests.py` uses the fixture, and the agent's task there is to get the tests passing. The folder's README states the goal in its title: "Iterate, get the tests green".